# Comparison: the `test-generator` and `api-docs-writer` sample agents

Two of the samples in the AI-Assisted Agent Generation Template, which belongs to the agent-development skill of the plugin-dev plugin in anthropics/claude-plugins-official, show the same trigger design applied to different jobs. Each has a proactive trigger, which applies after new work appears, and an explicit trigger, which applies when someone asks.

| | Test agent | Documentation agent |
|---|---|---|
| Identifier | `test-generator` | `api-docs-writer` |
| Requested job | Generate unit tests for code | Write and update API documentation |
| Proactive trigger | After the assistant writes new functions | After new API surface |
| Explicit trigger | A user request for tests on a specific module | Explicit doc requests |

The template shows the test agent's generated JSON in full. Its two triggers are named in the `whenToUse` field, and the developer saves the agent as `agents/test-generator.md`. Its system prompt asks for test cases that cover happy paths and edge cases, adherence to project testing conventions and high code coverage. The expected output is complete test files with test suite structure, setup/teardown if needed, descriptive test names and comprehensive assertions.

For the documentation agent the template gives only a summary of the result. The agent file has a prose-style trigger description and a "When to invoke" section in the body, which covers the two cases in the table.

A developer who cares about activation can state it in the request, since the template advises telling Claude when the agent should activate. Its example is:

```
"Create an agent that generates tests. It should be triggered proactively after code is written, not just when explicitly requested."
```